**Q: Our Claude agent finished some tasks sooner when we raised effort, and again when we tried a bigger model. Can I report those as straightforward latency wins?**

Report them with their price attached. A higher effort level (the setting for how many tokens a Claude model spends on thinking, text and tool calls) and a larger Claude model are both legitimate latency levers, but both cost money. What each one adds per task counts against the cost limit set for the workload.

So for each candidate, work out the added cost per task and check that it fits within that limit. A configuration that saves seconds while pushing spending past the limit doesn't meet the requirement.